**The cached prefix in a Claude API request**

The prefix is the leading portion of a Claude API request that prompt caching matches against. Matching happens at the byte level: a change anywhere in the prefix invalidates everything that follows it. Three architectural practices come from this rule. The system prompt is frozen, the tools are listed in a deterministic order, and volatile content, meaning text that differs between calls, is placed with care. A varying tool set or an unsorted `json.dumps()` in Python can invalidate the cache silently.